**We already send `server-side-fallback-2026-06-01`. Any reason to add another beta for Claude credit tokens?**

*It works today, and I don't like changing headers without cause.*

Your current beta already puts the fallback credit token fields on a refusal, as do `server-side-fallback-2026-07-01`, `fallback-credit-2026-06-01` and `fallback-credit-2026-07-01`. The reason to switch is visibility: `fallback-credit-2026-07-01` is the only one of the four that provides the object form and the outcome, which is the `usage.fallback_credit` object. With the other three you get neither.

Both calls need one of these betas, the request that might be refused and the retry, but they can carry different ones. If you upgrade, mind the platform: Amazon Bedrock and Claude Models on Google Cloud (Google managed) answer `server-side-fallback-2026-07-01` with a 400 error.